The ZAK token (Zoom Access Key), which authenticates a bot as a specific Zoom user, is required in three scenarios listed by the Zoom plugin's bot authentication reference. The first is a meeting with "Only Authenticated Users Can Join" enabled. The second is starting a meeting as the host when the host is not present, which takes the host's ZAK. The third is changing the bot's profile picture to match a user. A regular meeting join needs none.